Aisha, a site reliability engineer, bundles an MCP server and a background monitor into a Claude Code plugin and commits it to the on-call repository's `.claude/skills/`. Her colleagues trust the folder, but they report that the server needs their approval and that the monitor never starts. She assumes the packaging is broken.

Both effects are deliberate. A plugin checked into a repository is a project-scope plugin, and Claude Code restricts its code-running components beyond the workspace trust check. The MCP servers it declares go through the same per-server approval as servers in a project `.mcp.json`, so each server has to be approved. Its background monitors do not load at all.

These limits don't apply to a plugin under a user's own `~/.claude/skills/`. A colleague who wants the monitor can keep the plugin folder there instead of relying on the repository copy.